Two hundred traces, containing 322 subagent calls recorded from 2026-09-01 to 2026-09-02, supplied figures such as an agent's share of traffic and its input tokens per call for the support-desk audit of 2026-10-09 in anthropics/single-agent-loop-kit. According to the as-tool run's `PLAN.md`, which cites these figures as evidence for each agent's verdict, the backing record is `single-loop/inventory.tsv`. The numbers themselves came from passing the trace file, `traces/traces.jsonl`, through `coupling_map.py`.